`speed`, `effort` and `inference_geo` are not top-level agent fields in Claude Managed Agents (beta). They sit beside `id` when `model` is written as an object:

```json
{"id": "claude-opus-5-6", "speed": "standard", "effort": "high", "inference_geo": "global"}
```

The field accepts a bare model ID string too, such as `"claude-opus-5-6"`. For `model` fields that a create request omits, such as `effort`, the response fills in defaults.